URL-based web discovery of skills exists as a pattern because someone at Cloudflare could share the idea openly and another maintainer could see it. The case supports a wider argument: an open process yields newer, more ergonomic approaches than a closed, single-threaded roadmap does, since anyone can contribute and the strongest ideas prevail. That argument for keeping skills an open standard was made by Andrew Qu of Vercel.